`/schedule` is the command for scheduling a task in Claude Cowork, and you can type it in any Cowork task. Scheduled tasks are ones that Claude runs automatically or on demand. The "Scheduled" item in the left sidebar is a second route, letting you view, create and manage them. Because scheduled tasks run in the cloud, your computer doesn't have to be awake and the Claude Desktop app doesn't have to be open.